**Q: What are my options for `the certificate is signed by an authority this host does not trust`? It's coming from mail on a self-hosted Claude Managed Agents server.**

There are two. A certificate authority is the issuer that signs a certificate, and your Managed Agents server doesn't trust the one that signed the mail server's certificate.

The first option is to replace that certificate with one from an authority that your server already trusts. The second suits teams that run their own certificate authority: set up the Managed Agents server to trust it.

Whichever you choose, restart the server after the fix. The message appears in the server log and in `check-mail` output. A name mismatch is reported separately, as `the certificate is not valid for the configured host`.